**`Skill` in a subagent's `tools` list**

`Skill` is the tool through which a Claude Code subagent finds and invokes skills. When a custom subagent's agent file includes a `tools` list, `Skill` should stay in that list, so the subagent can still invoke skills that its `skills` field doesn't name. A list that keeps it looks like this:

```yaml
tools: Bash, Glob, Grep, Read, WebFetch, WebSearch, Skill
```